**Our CDN allowlists on `Referer`, and that breaks our MCP App in Claude on iOS. What should we match on instead?**

Switch the allowlist to the `Origin` header. WebKit on iOS drops `Referer` from cross-origin subresource requests but still sends `Origin`, so a rule built on `Origin` can recognize iOS traffic. Requests coming from an MCP App in Claude carry an `Origin` under `claudemcpcontent.com`.

Be careful with the wildcard `*.claudemcpcontent.com`: other connectors' MCP Apps match it too and could read the responses. Don't return `Access-Control-Allow-Credentials`. Apply the wildcard only to public files, or to an API that demands a token your app attaches to every request and that answers with `Cache-Control: no-store`.